A chief technology officer is tempted to copy example numbers from a published walkthrough and use them as targets for his own engineers. The Claude Code ROI guide in the `anthropics/claude-code-monitoring-guide` repository includes a warning that bears on this: its metrics and examples are generated from limited sample data and hypothetical scenarios.

It names four ways workflows vary. Team practices differ, since some teams prefer frequent small commits and others batch larger changes. Project types differ, as frontend patterns are unlike backend API work. Developer experience matters: senior developers may use Claude for architecture review, while junior developers focus on implementation assistance. Organizational culture, including code review practices, testing requirements and deployment processes, also influences usage.

The guide says each organization should define productivity in its own context. Claude Code provides the measurement tools, and interpretation depends on the team's goals and workflows.